A team maintaining a warehouse scheduling service runs the PHPStan static analyzer on every commit. Their code separates Claude's reasoning from its final schedule by comparing a string on each piece of the reply, and a reviewer asks whether there is a check that tells the analyzer more.

The Anthropic PHP SDK offers two valid ways to detect a thinking block, the content block that carries Claude's extended thinking. One is `$block->type === 'thinking'`. The other is `$block instanceof ThinkingBlock`. Both identify the block, but `instanceof` also narrows the type for PHPStan, so the analyzer knows which class it has inside the branch. For this team, `instanceof` is the better fit:

```php
use Anthropic\Messages\ThinkingBlock;

foreach ($message->content as $block) {
    if ($block instanceof ThinkingBlock) {
        echo $block->thinking;
    }
}
```

A project without static analysis can keep the string comparison.